**I'm thinking of trying Build Once AI Pages, but I assume that once a page is live it's frozen, and any fix means a new link for everyone. Is that right?**

No, that assumption is mistaken. According to the Claude marketplace listing for Build Once AI Pages, a plugin that publishes and hosts web pages from an AI, a published page can be updated later at the same address. If you put an HTML page online, share it, and then spot a typo, the corrected version can go up at the address people already have. The listing also says a page can be taken down later. Its wording covers both options in one sentence: "Update it at the same address or take it down later."